Nearly 90 years is how long T. Rowe Price's research process has served the firm's clients, and Claude was presented on September 10, 2026 as an extension of that process. The executive who framed it this way said Claude lets the firm's investment professionals "cover more ground and go deeper on what matters." He is Eric Veiel, who serves as the firm's President, Co-head of Global Investments, and Chief Investment Officer.